The owner of a twelve-person catering company is hiring an event coordinator. She has nobody in recruiting and no layer of management above her, so a long corporate interview loop makes no sense, but she has not settled on an alternative.

Anthropic's Small Business plugin covers her case in the job-post-builder skill. For a business under roughly 25 people, the skill notes that there is no recruiter and no skip-level. Its default interview process is two owner-run stages plus a work sample:

1. A 20-minute screening call
2. A working interview
3. A short final talk on terms and start date

This default is a suggestion for users who do not yet know their process. The skill tells Claude to confirm it before proceeding, because each stage gets its own question set in the interview guide.